An operations manager named Fatima is torn. One colleague wants to let Claude run the weekly inventory summary entirely by itself from day one, while another refuses to rely on it for anything. She needs a middle path for her logistics channel.

For Claude Tag, which is Claude working in a team's channels and threads, the recommended habit is to extend trust a step at a time. First, give both Claude and yourself ways to check the work. Fatima might hand over last week's figures for comparison and review each summary herself. Then, once the results on that one kind of task are reliably good, let Claude do more on its own. The judgment is made per kind of task, so dependable inventory summaries are the grounds for giving Claude Tag more independence on inventory summaries.